Dele's manager added a line to the sprint board: "Apply for the trust badge on our Claude listing." Their inventory-lookup connector went live last week, and Dele has spent twenty minutes clicking through the developer portal hunting for a request form.

He can stop searching. In the Claude directory, which claude.ai, the Claude desktop and mobile apps, and Cowork share, there is no application for the **Verified** label, so a developer cannot apply to have a published MCP connector made Verified. A published connector carries the **Community** label by default, which is what Dele's listing shows. The useful replacement for that sprint task is reading Anthropic's "Connector verification" page, which explains how a listing becomes Verified and what the two labels mean to people who install the connector.